A data journalist builds an interactive chart with Claude and previews it in a Code session on her laptop. The page stays blank because its charting script comes from an outside host. Her workaround is to download the script by hand after every update.

The newsroom's administrator can fix this in the configuration of Claude Desktop on third-party (3P). Where sessions run on the device, the app checks previewed pages against the egress allowlist, `allowedEgressHosts`, and blocks requests to hosts other than `localhost` and the listed ones. Adding the script's host to `allowedEgressHosts` lets previewed pages load scripts, fonts, or data from it.

The change has a side effect that the administrator weighs first: the same entry also opens that host to the agent's shell, so shell commands in Claude Code's sandbox can reach it as well.